Nadia administers IT for an engineering consultancy that uses Claude through Microsoft Foundry. A colleague handed her an upload command written for `api.anthropic.com`, with the key sent as `Authorization: Bearer`, and she has to adapt it for technical drawings.

On Microsoft Foundry, Claude's beta Upload File method authenticates differently: the key goes in an `api-key` header in place of the bearer header. The address also changes, starting with the Foundry resource name and placing `/anthropic` before `/v1/files`.

```bash
curl https://$ANTHROPIC_FOUNDRY_RESOURCE.services.ai.azure.com/anthropic/v1/files \
    -H 'Content-Type: multipart/form-data' \
    -H 'anthropic-version: 2026-10-21' \
    -H "api-key: $ANTHROPIC_FOUNDRY_API_KEY" \
    -F 'file=@/path/to/file'
```

Nadia defines `ANTHROPIC_FOUNDRY_RESOURCE` and `ANTHROPIC_FOUNDRY_API_KEY`, then removes the old `Authorization` line. The multipart content type, the `anthropic-version: 2026-10-21` header and the `file` form part stay the same as in her colleague's version.